**Q: Which import do I use for the embeddable version of Zoom's web meeting SDK, and can I write it with async/await?**

The embeddable option of the Zoom Meeting SDK for Web is called Component View, and it is imported from `@zoom/meetingsdk/embedded`. You get a client instance by calling `ZoomMtgEmbedded.createClient()`:

```ts
import ZoomMtgEmbedded from '@zoom/meetingsdk/embedded';

const client = ZoomMtgEmbedded.createClient();
```

Async/await works, because Component View has a Promise-based API. The sample code in the Zoom plugin's `zoom-meeting-sdk-web` skill (in anthropics/knowledge-work-plugins) defines an async function named `startEmbeddedMeeting`, which awaits `client.init()` to set up the client and then awaits `client.join()` to enter the meeting.